# Zoom User OAuth in a Multi-Tenant SaaS App

Anthropic's knowledge-work-plugins repository on GitHub contains a partner-built Zoom plugin for Claude. One of the plugin's use-case guides is titled "Building a SaaS App with Zoom OAuth Integration". It describes a multi-tenant SaaS application, meaning one app that serves many users, which connects to Zoom through User OAuth. Under User OAuth each person authorizes the app for their own Zoom account.

The guide's example is a meeting scheduling service. Users grant it access to their Zoom accounts, and it then creates and lists meetings on their behalf. It stores tokens securely for each user and deals with token expiration and refresh automatically.

In the architecture, a request travels from the user's browser to the SaaS app, and from the app to Zoom OAuth and then the Zoom APIs. The app also has its own database, which holds every user's tokens.

Setup begins in Zoom Marketplace, where the app is configured with App Type OAuth. Its redirect URL points at the app's callback route, given in the example as `https://yourapp.com/oauth/callback`. Three scopes are required: `meeting:write`, `meeting:read` and `user:read`.

The work is spread across three of the plugin's skills. The primary one is `oauth`, which covers the User OAuth authorization flow, token management and PKCE. The `zoom-rest-api` skill covers meeting and user API endpoints, and `webhooks` covers deauthorization notifications. Only `oauth` and `zoom-rest-api` appear in the guide's list of required skills.